**Questions about cheap and fast computer use on Claude 4.6 models**

The answers below follow Anthropic's article "Best practices for computer and browser use with Claude", published May 13, 2026.

*Do I have to pick a thinking token budget?*
With adaptive thinking you do not. Claude decides dynamically when to use extended thinking and how much, based on how complex the request is. During computer use it can reason about the screen, plan multi-step interactions and self-correct before it clicks or types. You set an effort level to steer the depth.

*Is turning thinking off the way to use the fewest tokens?*
It was not in Anthropic's UI automation tests of the Claude 4.6 models. Low effort finished with fewer total output tokens than disabled thinking, since the model made fewer mistakes and went through fewer retry cycles. Accuracy at low matched or slightly exceeded accuracy without thinking. Anthropic therefore recommended low for high-throughput or cost-sensitive workloads.

*When does disabling thinking make sense?*
Anthropic recommended it for 4.6 models on simple, well-defined workflows where low latency is the highest priority. It called the setting adequate for short, predictable tasks in which the UI is consistent and the workflow is known.

*What if that kind of latency-critical job was planned for Claude Opus 4.7?*
For the same scenario, the article's Opus 4.7 table suggested trying Claude Sonnet 4.6.

*What should a 4.6 integration use when neither cost nor speed dominates?*
Medium was the recommended default because it had the best accuracy-to-cost ratio. High was the advice for challenging one-shot tasks that must succeed on the first attempt, with the note that a system supporting retries may reach the same eventual success rate at medium.